**Q: My understanding is that Claude can save a Lifesight plan, but a person still has to sign off before it becomes the workspace default. Is that correct?**

Yes, that's how it works. Through the Lifesight connector, Claude can save a named budget plan when you request one, but turning a plan into the workspace default is a further step that the connector does not complete alone. That step needs separate human approval, and the approval is given inside Lifesight, the marketing measurement platform itself. The connector's tool list includes `save_budget_plan` alongside `request_plan_promotion` and `get_approval_status`, and the decision about the default plan stays with a human approver in Lifesight.